An equipment rental owner has run out of options. Her vendor's portal has no Claude connector, isn't on Zapier and can't send files on a schedule. She asks whether the numbers could be pulled straight off the portal's screens.

The build-connector skill in Anthropic's Small Business plugin calls this a screen-level workaround and places it last of its four build paths, for use when everything else failed and the need is real. It is fragile by nature: it breaks whenever the vendor changes their interface, which vendors do without warning.

The skill considers it appropriate only when:

- The data genuinely cannot be reached another way.
- The need is significant enough to justify the maintenance.
- The owner understands it will break, and roughly how often.

Before going there, Claude is told to state the fragility plainly, and the skill's example asks whether a weekly manual export would do instead.